**The cheaper model raised the bill**

Jonas switched his recipe-import agent to a model with a lower per-token price. The monthly Claude API spend went up, and he can't say whether the imports got worse.

Per-token price is not per-task cost. A cheaper model that needs more turns or retries can cost more end to end. When optimizing Claude API spend, Jonas should roll usage up per completed task, run each configuration more than once, and read cost and pass rate together.

He also needs a quality bar before changing anything. That means building an eval (a fixed set of test cases with expected answers), running baseline trials, and deciding from them what pass rate the product requires. That pass rate becomes the constraint, and cost is the thing he minimizes under it. Without an eval, savings cannot be told apart from regressions.